Fatima's hosting environment cannot keep connections open for long, yet her scheduling tool asks volunteers questions that some answer weeks later and some ignore entirely. She has looked at both a shared database and cookie-based routing.

Neither removes her problem, according to the Model Context Protocol (MCP) proposal SEP-2322 (Multi Round-Trip Requests, created 2026-02-03). Both approaches rely on an SSE stream, which causes problems in environments that cannot support long-lived connections. Both also keep an instance of the tool in memory on a particular server indefinitely. This is especially problematic for elicitation, where the server asks the user for input, because the answer may take days or months, or never come.

The proposal aims at a solution that does not depend on an SSE stream. Since SEP-2322 is Final and kept as a historical record, Fatima should implement from the current MCP specification.